Work can carry on while Claude writes a summary of older turns, provided the right kind of compaction is used on the Claude API. The beta threshold kind does not allow it, as it executes within whichever request reaches the token threshold. The beta on-demand kind does: the block is swapped in upon arrival, and recent turns can be kept verbatim as well. The option is called compaction in the background.